An action that never reached the browser still needs a precise answer. When you run the loop yourself with the beta browser toolset in the Anthropic TypeScript or Python SDK, each call left over after a failure gets a `tool_result` that is flagged as an error, says which toolset the call belonged to, and uses wording that Claude's browser use tool fixes word for word. The flag is `is_error: true`, the toolset field is `toolset_name`, and the wording is `Not executed: an earlier action in this turn failed.`